# Self-test: five short questions on the Claude API, with answers

**1. Name the two things that your code can use through the Claude API.**
Claude models and Claude Managed Agents. With direct model access, your code sends messages to Claude. Claude Managed Agents is managed agent infrastructure, and with it your code runs agent sessions in managed cloud sandboxes.

**2. Your Developer API key is scoped to the organization, and you call Claude through a client SDK. Which header is still your job?**
`anthropic-workspace-id`. Its value is the ID of the workspace that the request runs in, for example `wrkspc_01AbCdEfGhJkLmNpQrStUvWx`. The SDK sends the authentication, version and content-type headers, but it leaves this one for you to pass.

**3. A script has to manage your organization through the Admin API. What does it authenticate with?**
Admin API keys and tokens. The same answer applies to managing an organization through the Compliance API.

**4. Where do you create a custom agent skill?**
In the Skills API, which creates and manages custom agent skills. Its endpoints are `POST /v1/skills` and `GET /v1/skills`.

**5. Claude is offered through the first-party Claude API and through cloud platforms. On what grounds do you choose between them?**
There are four: your infrastructure, feature availability, your compliance requirements and your pricing preferences.

Question 2 has a condition worth rereading. The workspace header is required when the credential is a Developer API key scoped to the organization.